**Q: I need to tell a counterparty to keep their records because a dispute is coming. Does /demand-draft in claude-for-legal have an outline for that?**

It does. The preservation demand skeleton in Anthropic's litigation-legal plugin applies when you have not provided your own template, and it has eight parts:

1. Parties and context: what dispute is anticipated
2. Scope: categories of documents, data, systems and communications
3. Custodians: named individuals expected to have relevant material
4. Date range
5. The affirmative preservation obligation: suspend auto-delete, preserve metadata, preserve devices
6. Consequences of spoliation: adverse inference, sanctions, fee-shifting
7. An acknowledgment request
8. Signature block

Like the skill's other skeletons, it can be changed when the facts require.